The `bedrock` feature of the Rust `anthropic` crate turns on support for Claude in Amazon Bedrock (the `bedrock-mantle` endpoint). It is added along with `tokio`, which needs the features `macros,rt-multi-thread`:

```bash
cargo add anthropic --features bedrock
cargo add tokio --features macros,rt-multi-thread
```

PHP and Ruby take another route and pair the Anthropic SDK with an AWS library. PHP installs both in a single command, `composer require anthropic-ai/sdk aws/aws-sdk-php`. Ruby uses two commands, `bundle add anthropic` and `bundle add aws-sdk-core`.